**Where CRM calls live in Zoom Revenue Accelerator**

A developer who needs Revenue Accelerator's CRM calls can find them all behind one prefix. Paths begin with `/zra/crm/` and are appended to `https://api.zoom.us/v2`, as in this example:

```
GET https://api.zoom.us/v2/zra/crm/accounts
```

There are 12 such operations, and none is marked deprecated. The Zoom plugin for Claude, a partner-built plugin in anthropics/knowledge-work-plugins, groups them in its Revenue Accelerator API reference under the tag named CRM.